**`idleCompaction` version requirement**

The `idleCompaction` key, which controls whether Claude Code compacts a long conversation you've stepped away from, requires Claude Code v2.1.290 or later. Earlier versions ignore the key, so setting it to `false` changes nothing there. On those versions, turn off the auto-compaction setting `autoCompactEnabled` to stop idle compaction.